**Choosing a token URL that claude.ai will save**

Before entering the address for the OAuth token exchange of an MCP tunnel connector in Claude Enterprise, test it against two questions. Is it under `tunnel.anthropic.com`? Does it share its origin with the URL in **Authorization endpoint**? A yes to one of them is sufficient. With two noes, claude.ai refuses the value, since those are the only URLs allowed in the **Token endpoint** field of a Tunnel OAuth configuration.